An identity can be tried on examples, a constant can be computed, and a supposed counterexample can be tested numerically. Whenever a calculation of that kind would confirm a step or destroy it, the sub-agent drafting `proof.md` is expected to run it in `python3`. The motto attached is "Checking beats believing," and it comes from the DRAFT BRIEF that `/math-proof:siege`, a skill of the math-proof plugin, hands to its judge after the rounds end.